**Briefing: Vercel's eve agent framework**

*What it is.* eve is a framework for building agents. Andrew Qu, Chief of Software at Vercel, told Anthropic in an interview that Vercel was releasing it. Vercel is a platform that developers use to build and deploy web applications and agents, and Qu said eve is based on everything the company learned from building agents and shipping those experiences itself.

*Role of skills.* Skills are one of eve's core pieces. A skill is a package of knowledge or process for an agent, and Anthropic published Skills as an open spec.

*What makes up an agent.* While describing eve, Qu named four components:

1. Tools.
2. The initial system instructions.
3. Skills.
4. Channels, meaning the interfaces for communicating with the agent.

*Where customization happens.* Of the four, Qu said skills are probably the biggest thing people customize. He expects the system prompt to be dense. The way people actually iterate on an agent, Vercel thinks, is by adding and removing skills.

*State of practice.* Anthropic asked whether teams were starting to build whole agents out of skills. Qu said this was happening internally at Vercel, though it still felt new. He described a lot of Vercel's work as skill-based, producing agents that are heavier in markdown and resources.

*Outlook.* Qu separated Vercel's practice from that of the wider field: "I don't think it's a big industry-wide thing yet, but I think it will be." The second half of that statement is his prediction.